**Our OIDC discovery URL isn't the same as the `iss` value in our tokens, and we use our own certificate authority. Can a Claude API federation issuer still use discovery?**

Yes. A `jwks` object of type `discovery` has an optional field for each situation. Set `discovery_base` when the discovery URL differs from `issuer_url`. Set `ca_cert_pem` to a custom CA in PEM format, up to 8192 characters, for TLS verification of the JWKS (signing key set) fetch. An example body for `POST /v1/organizations/federation_issuers`:

```json
{
  "issuer_url": "https://idp.example.com",
  "name": "company-idp",
  "jwks": {
    "type": "discovery",
    "discovery_base": "https://discovery.example.com",
    "ca_cert_pem": "<CA certificate in PEM format>"
  }
}
```

The `issuer_url` still has to match the token's `iss` claim exactly.